**Claude Platform on AWS: Messages API URL**

Claude Platform on AWS accepts requests to the beta Create a Message endpoint (the Messages API) at this address:

```
https://aws-external-anthropic.$AWS_REGION.api.aws/v1/messages
```

`$AWS_REGION` is a shell variable that holds the AWS region, and it sits inside the hostname between `aws-external-anthropic` and `api.aws`. The path, `/v1/messages`, is the same one that the direct Claude API uses at `api.anthropic.com`.